A regulatory analyst who reports on both Commerce Department and health department activity wants a dedicated feed for each office she follows, but two of them offer none. The Regulatory Source Catalog for the reg-feed-watcher skill, in Anthropic's claude-for-legal regulatory-legal plugin, gives a workaround for each. The news page of BIS, part of Commerce, at `https://www.bis.gov/news-updates`, is HTML only, so the catalog says to use the Federal Register API for BIS rule-level events. That API is an open JSON endpoint that can be filtered by agency:

```
https://www.federalregister.gov/api/v1/documents.json
conditions[agencies][]=<slug>
```

HHS OCR is included in the HHS-wide RSS feed but has no OCR-specific feed, so its items arrive within the department's broader stream. The catalog's URLs were verified as of May 2026.